A systems administrator at a university knows exactly which steps she wants automated for a recurring staff request, but she has no spare days to write the code herself. She also wants to see what gets built before anyone relies on it.

Serval, a service management platform on Claude Marketplace, addresses this with Catalyst, its AI agent powered by Claude. As Serval's listing describes it, the admin explains the automation in plain language and Catalyst drafts a code-based workflow. The result is a draft, which the admin then reviews and publishes. That step matters because Serval's help desk agent, which resolves employee requests in Slack or Microsoft Teams, uses only workflows that admins have approved and published. The administrator supplies the description, Catalyst writes the workflow, and she decides whether it goes live.